Update Agent is the Claude Managed Agents endpoint on Amazon Bedrock that changes an existing agent. It belongs to the beta API and is called as `POST /anthropic/v1/agents/{agent_id}` on the host `https://bedrock.$AWS_REGION.amazonaws.com`, where `$AWS_REGION` stands for the AWS region. The path parameter `agent_id` is a string holding the unique identifier of the agent to update. A successful call returns a `BetaManagedAgentsBedrockAgent` object, which represents a Managed Agents `agent` on Amazon Bedrock.

```
POST https://bedrock.$AWS_REGION.amazonaws.com/anthropic/v1/agents/{agent_id}
```